Getting hold of a turn's tool output as an ordinary Python dict, before Claude sees it, is possible inside the loop of the Claude API's Python tool runner (beta), the helper created by `client.beta.messages.tool_runner(...)`. The dict has a `role` of `"user"` and a `content` list of blocks. Two guards surround it: ask for it only when the message stopped with `"tool_use"`, and edit it only when it is not `None`. The method that produces it is `runner.generate_tool_call_response()`.

```python
for message in runner:
    tool_response = None
    if message.stop_reason == "tool_use":
        tool_response = runner.generate_tool_call_response()

    if tool_response is not None:
        for block in tool_response["content"]:
            print(block["type"])

    print(message.content)
```